**`pathToClaudeCodeExecutable` in the TypeScript Agent SDK**

`pathToClaudeCodeExecutable` is an option in the TypeScript Claude Agent SDK that holds a path to the Claude Code CLI. It is one of two places where the SDK looks for the CLI. The other is the platform package bundled with the SDK. When the CLI cannot be found, match the message you see to tell whether the bundled package or the file at the resolved path is missing.